A finance journalist in Lisbon is writing a piece on digital banks that use AI, and one name keeps coming up in her notes without any background. She wants to know who is behind it and how large it is before she describes it to readers. The company is bunq, which Anthropic's customer story describes as Europe's second-largest neobank. Ali Niknam founded bunq in 2012, and it was built to serve people and businesses with an international lifestyle. According to that story, bunq serves 20 million users across Europe, who spend, save, budget and invest through one app. For her article she can therefore write that bunq, founded by Niknam in 2012, ranks second among European neobanks and has 20 million users on its single app, attributing the figures to Anthropic's account of bunq.